An infrastructure contractor opted one agent deployment into an extra pre-release feature months ago. Now the API no longer accepts that value, and he needs to fix his Terraform configuration without recreating the resource.

The value lives in `betas`, an optional list of strings on the `anthropic_beta_deployment` resource of the Anthropic Terraform provider. Its entries are sent in the `anthropic-beta` header, in addition to `managed-agents-2026-04-01`, which is always sent, and the values in the provider's own `betas`. He does not need to list `managed-agents-2026-04-01` himself.

Changing only this list updates the resource in place. When the API stops accepting a value, the fix has two steps. He first corrects the `betas` list, and then he runs:

```shell
terraform apply -refresh=false
```